Verifying an MCP tunnel deployment requires the tunnel's domain, and there are two places to find it after Anthropic's Helm chart (version 2.1.0) creates the tunnel with programmatic access. MCP tunnels on Claude Platform are in research preview. In the Claude Console, pick the tunnel's workspace in the sidebar picker, go to the MCP tunnels page and open the tunnel's detail page. From the cluster, decode the value that the chart's setup component stored in the `mcp-tunnel` Secret under `tunnel-domain`:

```bash
kubectl -n mcp-tunnel get secret mcp-tunnel \
  -o jsonpath='{.data.tunnel-domain}' | base64 -d
```